**We told our automated eval hillclimb to maximize score on our Claude app and mentioned cost informally. The bill went up. What went wrong?**

Cost was never registered in the objective, and an optimizer optimizes exactly what is registered. In one measured search, a quality-only climb raised cost per deliverable by 75%.

When the real goal is cost subject to quality, the adoption gates are the objective. A candidate change is adopted only if it passes all three:

1. **Quality band:** the held-out score stays within a named band of the incumbent.
2. **Cost margin:** it is strictly cheaper beyond a registered margin, at the stated pricing basis.
3. **Mechanism:** the predicted cause of the saving appears in the measurements.

Write these gates into the plan sign-off before round 1.